# Comparing the Sensitive Values of a Zoom App

A Zoom App built with the Zoom Apps SDK works with several secrets and tokens, and they do not share an origin or a handling rule. The comparison below follows the environment variables reference of the partner-built Zoom plugin for Claude, which is published in Anthropic's knowledge-work-plugins GitHub repository.

| Value | Status | Origin | Purpose or rule |
| --- | --- | --- | --- |
| `ZOOM_APP_CLIENT_SECRET` | Required | Zoom Marketplace -> your Zoom App -> App Credentials | OAuth token exchange; server-side only |
| `SESSION_SECRET` | Recommended | Your own secret manager | Session signing/encryption |
| `ZOOM_ACCESS_TOKEN` | Runtime-only | OAuth flow | Not hardcoded in repo files |
| `ZOOM_REFRESH_TOKEN` | Runtime-only | OAuth flow | Not hardcoded in repo files |

The client secret is looked up. It sits on the App Credentials page in Zoom Marketplace, the same place where the value of `ZOOM_APP_CLIENT_ID` is found, and the plugin's instruction is to keep it on the server side alone.

`SESSION_SECRET` is made by the developer. The developer generates it and manages it in a secret manager of their own, and the app uses it to sign and encrypt sessions. The plugin recommends this variable without marking it as required.

The two tokens are produced while the app runs. `ZOOM_ACCESS_TOKEN` and `ZOOM_REFRESH_TOKEN` are listed apart from the standard `.env` keys as runtime-only values. They are to be generated during the OAuth flow and should never be hardcoded in files in the repository.

One further note concerns the app credentials: the plugin advises one set for development and a separate set for production.